**Transcripts stay until deleted**

Weeks after testing a meal-planning agent, a hobbyist developer finds that every trial conversation still exists. He had assumed that transcripts disappeared by themselves, the more so because the agent signed in to a grocery service with credentials from a vault, the per-user credential collection in Claude Managed Agents (beta, header `managed-agents-2026-04-01`).

What he sees is the expected behavior. A Managed Agents session is a stateful resource, and its transcript persists until the developer deletes it. To clear out the trial runs, he has to delete them himself.

Managed Agents, vaults included, is not eligible for zero data retention (ZDR). There is a single exception: self-hosted Managed Agents under Legacy ZDR. Attaching a vault to a session doesn't change that eligibility.